`migration/cost-log.tsv` receives one timestamped line from the Claude Code Migration Kit's dependency-map step. If the file is absent, Claude creates it with this header:

```
step\ttimestamp\twall_clock_min\ttokens\tsubagents\tmodel
```

Rows are plain tab-separated values with no `key=` prefixes. Real values go in where they are available, and `unknown` goes in where they are not. The step number and values vary from row to row, but the format does not.